**Q: I snapped a photo of an invoice and the lines don't add up to the total at the bottom. What is the ap-processor skill supposed to do with that?**

That situation fails the footing check in the ap-processor skill of Anthropic's Small Business plugin. The check tests whether line items plus tax plus freight equal the bill's total. When they don't, the skill tells Claude to report the mismatch and state both figures. According to the skill, a mismatch like this usually means a line was cropped out of a photo, and that is exactly the case where a plausible-looking guess does the most damage. A total that does not foot is also tagged low confidence.